**MCP toolset defaults**

An MCP toolset in Claude Managed Agents (beta) gives an agent the tools of an MCP server, and by default it enables every tool that server exposes. Set `default_config.enabled` to `false` (`defaultConfig.enabled` in Java and PHP, `DefaultConfig.Enabled` in C# and Go) and enable tools by name. Tools that the server adds later then stay off. MCP servers the agent does not use should be removed from its configuration.